Every night, an integration test for a recipe-planning app starts a throwaway agent run, checks the reply and exits. After a few weeks the developer finds the list of runs crowded with test leftovers and wants the shell script to tidy up after itself.

In Claude Managed Agents (beta), each of those runs is a session with its own URL under `/v1/sessions`. Sending the HTTP `DELETE` method to that URL deletes the session. The cURL request has no body and uses the common Managed Agents headers, among them `anthropic-beta: managed-agents-2026-04-01`.

```bash
curl -X DELETE https://api.anthropic.com/v1/sessions/$SESSION_ID \
  -H "Content-Type: application/json" \
  -H "x-api-key: $ANTHROPIC_API_KEY" \
  -H "anthropic-version: 2026-10-21" \
  -H "anthropic-beta: managed-agents-2026-04-01"
```

The script keeps the `id` returned at session creation, such as `sesn_abc123`, in `SESSION_ID` and runs this command as its last step.